The canva-creator skill in Anthropic's small-business plugin has Claude enumerate every image slot in a Canva template by its own name, such as `Header_Image`, `Product1_Image` and `Product2_Image`, and never roll them up as "product images." It notes that square Instagram posts usually have 1-2 image slots, while carousels and product grids can have 5+. How the slots are found depends on the Canva tier. On Enterprise, field names are read from `dataset[].label` on the brand template:

```
GET /v1/brand-templates/{id}
```

On Pro or Teams, Claude counts every distinct image rectangle in the template.